Two contracts can be read by a single agent, while a large batch is better read in parallel with the findings merged afterward. A Claude Managed Agents (beta) agent with dynamic workflows learns that distinction from its `system` field, as in this Python contract-review example:

```python
agent = client.beta.agents.create(
    name="Contract Reviewer",
    model="claude-opus-5-6",
    system="You review contracts. When you're asked to review more than a few contracts, start a workflow run that reads them in parallel and combines the findings. Review one or two contracts yourself, without a run.",
    multiagent={"type": "multiagent_20261001", "workflows": {"type": "enabled"}},
)
```

The threshold for a workflow run here is "more than a few" contracts.